Before anyone adopts, files or invests in a proposed mark, a registered trademark attorney evaluates it. That statement is part of a disclaimer beginning "This is a first pass, not a clearance opinion," which Claude is told to show above every output, unsoftened and never omitted. The requirement is set by `clearance`, the trademark triage skill that Anthropic publishes in the IP Counsel plugin (`ip-legal`) of the anthropics/claude-for-legal GitHub repository.